Claude places a client secret in the body of its token request when it auto-connects users to a connector through Enterprise Managed Auth on Team and Enterprise plans. The authentication method that an authorization server has to accept for this is `client_secret_post`. Any secret or key that belongs to Claude's registered client should be mandatory on the request. The client itself is named by the `client_id` parameter, which is the URL of the document when registration uses a Client ID Metadata Document.